If you write a skill in Claude Desktop on one computer and then look for it on a second one, it won't be there until you move it over. In Claude for Government, this holds for every skill (reusable instructions for Claude) that you created or uploaded yourself. The reason is where they are kept: such skills are stored on the device where you added them.